**StockPilot workshop dependencies**

StockPilot, the `uv`-managed project for Workshop W5 at Code with Claude 2026, depends only on `anthropic`, `rich`, `pyyaml` and `python-dotenv`, as listed in `pyproject.toml`. A new dependency is added with `uv add`, followed by the package name. If `uv sync` fails on package resolution, the thing to check is whether the user is behind a proxy that blocks PyPI.

```bash
uv add <pkg>
```